Tickets at an internet provider's help desk are sorted by a label that Claude picks. The developer maintains a lookup table that maps variant spellings back to the three real queue names, and would like to delete it.

With Claude structured outputs, the allowed values go into the JSON Schema as an `enum`, and a single fixed value goes in as a `const`. The output matches them exactly.

```json
{ "type": "string", "enum": ["billing", "outage", "setup"] }
```

Both keywords accept only strings, numbers, booleans or nulls. Listing whole objects or arrays as enum choices, such as a queue object with a name and an owner, returns a 400 error, because complex types within enums are unsupported. The help desk can keep the enum to queue names and look up each owner in its own code. Some rules differ on Claude 5.5 and earlier models.